**At what point do new chats start getting indexed under our key rather than Anthropic's? Setting up CMEK on Claude Enterprise next week.**

Once the key takes effect, which can be up to a day after you add it. From then on, chats and project files that are added or updated get indexed for search under your customer-managed encryption key (CMEK).

Plan around that delay instead of the moment you finish setup. Data written before the key takes effect is encrypted with Anthropic's key. Expect a search side effect too: content added on the day you add the key might be missing from results until it's next updated.